**Interleaved thinking beta has no effect on Claude Opus 4.6**

*I've always understood that sending `interleaved-thinking-2025-05-14` gets Claude to think between tool calls. I'm sending it to `claude-opus-4-6` with extended thinking and a `budget_tokens` value, and I still see thinking only at the start of the turn. Is my beta name wrong?*

The name is right, but the assumption doesn't hold for this model. Claude Opus 4.6 ignores the `interleaved-thinking-2025-05-14` beta, so sending it changes nothing, and extended thinking without interleaving happens just once, when the turn begins.

To have Claude Opus 4.6 think after tool results on the Claude API, use adaptive thinking (thinking type `"adaptive"`) in place of extended thinking with its fixed budget. The beta remains the fix on models where interleaving works.